Protection under customer-managed encryption keys (CMEK) looks forward only. In this feature, Anthropic encrypts certain data at rest that Claude stores, using a key the organization created in AWS KMS, Google Cloud KMS, or Azure Key Vault. The key covers only data that is written after the key takes effect. Anything written earlier than that moment is not protected by the organization's key.